**Routing forms in Calendly for Claude: supported? Which tools?**

Two routing form tools are included on Calendly's listing in the Claude marketplace:

```
routing_forms-list_routing_forms
routing_forms-get_routing_form
```

Both begin with the prefix `routing_forms-`. The first has a list action and ends in the plural `routing_forms`, and the second has a get action and ends in the singular `routing_form`. They are the last two entries in the listing's tool list, which also has groups prefixed `event_types-`, `meetings-`, `availability-`, `locations-`, `scheduling_links-` and `shares-`.